Working from a teammate's old notes, a junior engineer calls a Zoom function by the name written there, and the server replies that it has no such thing. The exact message is `-32602 Can not found tool`.

The `zoom-mcp` skill of the partner-built Zoom plugin for Claude, in Anthropic's knowledge-work-plugins repository, explains the error: the requested tool name is not exposed by the active MCP server, meaning the hosted Zoom endpoint currently in use. The fix is to re-run `tools/list`, the discovery call that the skill treats as authoritative when a client exposes raw protocol inspection, and to use the current tool names for that endpoint.

The endpoint matters because Zoom's MCP surfaces are separate. The main server lists `get_meeting_assets`, `search_meetings`, `get_recording_resource` and `recordings_list`, while Zoom Docs tools such as `get_file_content` belong to the dedicated `zoom-docs-mcp` server.